**Claude Code in a build pipeline**

Ingrid wants her nightly CI job to ask Claude Code one question about the repository and then finish. Nobody is at a keyboard, so an interactive prompt is useless. An older blog post told her to look for "headless mode."

That is the former name of non-interactive mode. Invoked with `-p` or `--print`, it executes a single prompt and exits, which suits CI, scripts, and piping:

```bash
claude -p "List the TODO comments in this repository"
```

The run is still saved as a resumable session. If Ingrid doesn't want that for nightly jobs, she adds a flag:

```bash
claude -p "List the TODO comments in this repository" --no-session-persistence
```

Should she later move the job into Python or TypeScript code, the Agent SDK is the equivalent in those languages.